While a rubric evaluation is under way in an outcome-oriented Claude Managed Agents session, an application cannot read what the grader is thinking, since that reasoning is not exposed. It can confirm that grading is still active. The session event stream of this beta feature provides a heartbeat for that purpose, with no reasoning content in it, under the type `span.outcome_evaluation_ongoing`.